**How long did it take Twilio's Feature Factory to go from hand-approved to running by itself?**

By Michael Carpenter's count, it took 23 design decisions and 40 days. Carpenter, a Twilio Director of Product, built the Feature Factory with Claude Code as a pipeline of specialized subagents: architect, spec, test generation, development, review and documentation. On day one he placed a human approval gate after every pipeline phase, which meant six interruptions per feature. By day 45, he said, the system ran headless, with no human in the loop, placing real phone calls and performing real validation. He described each step toward autonomy as earned.